**Q: New to this, so forgive me if it's obvious: once I install Claude Cowork, doesn't it scan my whole hard drive in the background so it can find my documents?**

It does not. Anthropic's Claude for legal adoption roadmap states that Claude Cowork does no background indexing of the user's drive. The desktop application reads local files only in folders that you explicitly grant it access to, and you grant that access from inside the application itself.

File access is scoped per user, in the same way that modern desktop applications handle file permissions on macOS and Windows. If you want Cowork to work with a folder of contracts on your laptop, you grant access to that folder, and Cowork does not read files in folders you have not granted.